**Four edits for computer use code outside Amazon Bedrock**

Computer use code written for Claude Fable 5.1 may send a beta header, a tool `name`, display dimensions and the type `computer_20251124`. Pointed at Claude Fable 5.2 on the Claude API, or on any platform other than Amazon Bedrock, that `tools` entry draws a 400 error. The repair has four parts: remove the beta header, leave out `name` and the display dimensions, revise the agent loop for the toolset, and replace the old type. What gets declared instead is the `computer_toolset_20260801` toolset.